**Wi-Fi drops mid-script, wrong model name, malformed request. Which Python exception for each?**

The Anthropic Python SDK has a separate class for each of those Claude API failures. A network error, such as a lost internet connection, raises `anthropic.APIConnectionError`. An invalid model or endpoint raises `anthropic.NotFoundError`. A bad request raises `anthropic.BadRequestError`, and its explanation is in `e.message`, so bind that exception with `as e` and print or log the message.

```python
import anthropic

client = anthropic.Anthropic()

try:
    response = client.messages.create(
        model="claude-opus-5-6",
        max_tokens=1024,
        messages=[{"role": "user", "content": "Hello"}],
    )
except anthropic.BadRequestError as e:
    print(f"Bad request: {e.message}")
except anthropic.NotFoundError:
    print("Invalid model or endpoint")
except anthropic.APIConnectionError:
    print("Network error. Check internet connection.")
```